Privacy and ethical walls between teams are what Anthropic says its sharing settings provide and support when a legal team brings other people into its work in Claude. Those people can be colleagues in other parts of the business, or clients and partners outside the organization. The thing being shared is a Claude for Legal artifact, an interactive tool that teams use and share in Claude.